The `rotation` block of the OpenTelemetry Collector's file exporter should be configured when storing logs from Claude Desktop on third-party (3P), because without it the collector empties the file each time it starts.

```yaml
rotation:
  max_megabytes: 100
  max_backups: 0
  max_days: <days>
```

`max_megabytes` gives the size at which a new file starts. Setting `max_backups` to `0` places no limit on the number of earlier files. `max_days` is the number of days after which earlier files are deleted.